Getting from raw single-cell input to differential expression results takes five steps in the example given by the scvi-tools skill of Anthropic's Bio-Research plugin. Validation comes first (`validate_adata.py`), followed by preparation, meaning quality control and the selection of highly variable genes (`prepare_data.py`). Model training is step three (`train_model.py`), clustering and visualization is step four (`cluster_embed.py`), and the differential expression analysis is the fifth and final step (`differential_expression.py`).